Continuing earlier work on the Claude API changes how a refused request is retried on another model. If a Resumable Messages request resumes after the server timeout or after `max_tokens`, no fallback runs. Where one does run, the new model begins the interrupted text afresh. Within message threads, whatever turn a fallback model wrote goes unstored, and a fallback model might be skipped. Threads also demand consistency: either all of their requests or none carry `fallbacks`, the server-side fallback (beta) field.